**Q: I started using Claude Code recently and people keep mentioning the 2.0 release. What did it bring for everyday use?**

Claude Code, Anthropic's agentic coding tool for the terminal and IDE, gained a new native VS Code extension in version 2.0.0. The whole app also got a visual refresh, which the changelog calls a "Fresh coat of paint throughout the whole app."

Two slash commands arrived in the same release. The `/rewind` command rewinds a conversation to undo code changes. The `/usage` command shows your plan limits. For someone who wants to back out of edits or check what their plan allows, those two commands date from 2.0.0.